A kept-warm 5-minute prompt cache, refreshed by keep-alive requests, fits Claude Opus 5.5 and Claude Sonnet 5.5 when only 1 or 2 gaps in 20 last between 5 minutes and an hour and none tops about half an hour. At default effort it undercut the 1-hour duration by 8% to 13% on Opus 5.5 and 8% to 16% on Sonnet 5.5. If every turn follows a pause above 5 minutes and few pass an hour, use the 1-hour duration: keep-alives cost a few percent more at 6-minute pauses and over 50% more at 45-minute ones.